**Revise, regrade, ask again**

The owner of a Claude-powered support bot reads several trial grades and disputes one. That is enough to reopen the rubric, change it and grade new cases. The owner is also asked whether something important is missing from the scoring, and whether anything harmless is being marked down. Rounds continue until the grader's scores match the owner's judgment, and they end only with explicit approval of the last version. This loop is the grading pilot's sign-off in the build-eval workflow.